**Q: Drawing an architecture diagram for Linked billing. Which boxes do I need for the approval step, and what labels the arrows?**

Three boxes: the customer's browser, your product's back end, and `auth.claude.com`. The last one plays two parts. It serves Claude's approval page, where the person signs in and approves your app, and it's also where your back end trades the one-time code for the connection ID and OAuth tokens.

For the protocol label, write "OAuth authorization code flow with PKCE." Arrows run from browser to back end (the click), back end to browser (redirect), browser to `auth.claude.com` (sign-in and approval), back through the browser to your back end (the code), and back end to `auth.claude.com` (exchange). Mark the diagram as beta, since Claude Platform OAuth behavior can change.